# Design note: how `RedisSessionStore` lays out a session

`RedisSessionStore` is the Redis reference implementation of the `SessionStore` interface in the Claude Agent SDK for TypeScript. It is example code to copy, neither published to npm nor maintained for production. It talks to Redis through `ioredis`, and its constructor accepts a `client` and a `prefix`:

```typescript
import Redis from 'ioredis'
import { RedisSessionStore } from './RedisSessionStore.js'

const store = new RedisSessionStore({
  client: new Redis({ host: 'localhost', port: 6379 }),
  prefix: 'transcripts',
})
```

The resulting object goes to `query()` as `options: { sessionStore: store }`.

## Keys

The `prefix` begins every key, and there are four kinds:

```
{prefix}:{projectKey}:{sessionId}             list
{prefix}:{projectKey}:{sessionId}:{subpath}   list
{prefix}:{projectKey}:{sessionId}:__subkeys   set
{prefix}:{projectKey}:__sessions              zset
```

The first list holds the main transcript, one JSON value per entry. The second holds a subagent's transcript entries. The `__subkeys` set records which subpaths exist under the session. The `__sessions` sorted set belongs to the project rather than to one session, and it maps each sessionId to its mtime in milliseconds.

## Writes and reads

When the SDK calls `append()`, the adapter sends an `RPUSH` and an index update together in a single `MULTI`. A call to `load()` fetches the list with `LRANGE 0 -1`. The lists have no size limit; a subclass can add a TTL with `EXPIRE` if one is needed.

## Checking it against a real server

The live tests need a running Redis and the `SESSION_STORE_REDIS_URL` variable:

```bash
docker run -d -p 6379:6379 redis:7-alpine
cd examples/session-stores/redis
npm install
SESSION_STORE_REDIS_URL=redis://localhost:6379/0 npm run test:live
```